**Q: If I create a Bedrock memory store with no description, do I get null back? Also, can I see who created a store?**

You get an empty string, not null. In the Claude API beta on Amazon Bedrock, the object returned for a Managed Agents memory store (a named container for agent memories) sets `description` to `""` when it is unset.

The creator appears in `created_by`, which identifies the caller that created the store. For example:

```json
"created_by": {
  "arn": "arn:aws:iam::111122223333:role/ExampleRole",
  "role_id": "AROAEXAMPLEID",
  "type": "role_actor"
}
```

Here the `type` is `"role_actor"`, with an IAM role `arn` and a `role_id`. The `created_by` field is null when no creator was recorded, so check for null before reading it.